**`--log-level debug` and the prefetched repo log lines**

On a Claude Code self-hosted runner (self-hosted environments are in public beta on Team and Enterprise plans), `--log-level debug` shows whether the runner picked up a pre-warmed clone, which is a repository clone you supplied ahead of time. Start the runner with the flag, then start a session on that repository. `Prefetched repo found at`, followed by the clone's path, confirms the clone is in use. `No prefetched repo, fresh init at` means nothing usable was at the printed path. In that case, verify three things: the clone's location, ownership by the runner's user, and a remote named `origin`.

```
--log-level debug
```